About a minute is the longest an admin should expect to wait, after saving a change to a Claude Tag credential or domain entry, before the change begins to be enforced. Slack threads already in progress pick it up along with threads started afterward. Tightening a credential to allow `GET` but not `DELETE` is one such change. The part of Claude Tag that enforces it is Agent Proxy, which injects credentials into Claude's requests at the network boundary.